**Python enables Claude Platform on AWS with an `[aws]` extra. What's the equivalent for our Node and .NET services?**

TypeScript and C# each have a dedicated package to install.

For TypeScript, run `npm install @anthropic-ai/aws-sdk`, then use the default import:

```typescript
import AnthropicAws from "@anthropic-ai/aws-sdk";

const client = new AnthropicAws();
```

For C#, run `dotnet add package Anthropic.Aws`, then construct:

```csharp
var client = new AnthropicAwsClient();
```

The class names differ: `AnthropicAws` in TypeScript and `AnthropicAwsClient` in C#. Both clients need an AWS region and a workspace ID, which can come from `AWS_REGION` and `ANTHROPIC_AWS_WORKSPACE_ID`, and neither value has a default. Once built, each client works like the first-party one and takes bare model IDs such as `claude-sonnet-5-6`.